**How soon a Claude Code network change takes effect**

About a minute is how long existing Claude Code cloud sessions take to pick up a new network access setting on an Anthropic-hosted environment. For example, after a domain is allowed, a `curl` call to it from a running session should follow the updated setting within that window, and if it's still blocked, the next step is a new session. This timing holds for requests that commands send through the agent proxy.